**`ANTHROPIC_FOUNDRY_API_KEY`**

`ANTHROPIC_FOUNDRY_API_KEY` holds the gateway's credential when Claude Code is routed to Microsoft Foundry through an LLM gateway, a proxy that an organization runs between Claude Code and the model provider. Claude Code sends the value to the gateway as the `x-api-key` header. Set it with `ANTHROPIC_FOUNDRY_BASE_URL`, which replaces `ANTHROPIC_BASE_URL`, and `CLAUDE_CODE_USE_FOUNDRY`, and only if your gateway team named Foundry. For Bash or Zsh:

```bash
export ANTHROPIC_FOUNDRY_BASE_URL=https://llm-gateway.example.com/foundry
export ANTHROPIC_FOUNDRY_API_KEY=sk-gateway-key
export CLAUDE_CODE_USE_FOUNDRY=1
```